Samir, a backend developer, added a third-party plugin catalog to Claude Code months ago, and it worked without complaint. Now the catalog and all the plugins he got from it have stopped loading. He assumes a name accepted once stays accepted, so he suspects a corrupted install.

Claude Code checks a marketplace's name every time it reads the marketplace's catalog, not just when the marketplace is added. If one was registered under a name that impersonates an official Anthropic marketplace before the check blocked it, the marketplace stops loading, and so do the plugins installed from it.

Samir's marketplace isn't declared inline in a settings file, so to keep it he waits for the maintainer to rename it and then runs `claude plugin marketplace update <name>`.